A shell script that runs a tool-use loop against the Claude Messages API, calling tools and returning their results, needs to know why each response stopped. That value is not nested inside the `content` blocks or the `usage` object. It is found at the root of the response JSON, and this command prints it when `$response` contains the cURL output:

```bash
echo "$response" | jq -r '.stop_reason'
```

The field to inspect in such loops is `stop_reason`.